**General availability of the Chat tab and advanced file analysis in Claude Desktop**

On 2026-07-14, the Chat tab and advanced file analysis in Claude Desktop moved from Beta to general availability as part of v1.21459.0. Each feature was still opt-in afterward, since the release changed neither who could use them nor their default values. The managed configuration keys that lost the Beta label were `chatTabEnabled` for the Chat tab and `chatAdvancedFileAnalysisEnabled` for advanced file analysis.